**The `tool_search_tool_result` block**

`tool_search_tool_result` is the block that carries results from the Claude API's built-in tool search tool, available on Claude 4.5 and later models. Its `tool_use_id` matches the `srvtoolu_...` ID of the search call, and its `content` is a nested `tool_search_tool_search_result` object listing the discovered tools in `tool_references`. The developer keeps this block in the message history as is. In JSON:

```json
{
  "type": "tool_search_tool_result",
  "tool_use_id": "srvtoolu_01ABC123",
  "content": {
    "type": "tool_search_tool_search_result",
    "tool_references": [{ "type": "tool_reference", "tool_name": "get_weather" }]
  }
}
```